**Reading a flagged-message case with AWS credentials**

A team that works with an AWS access key ID, secret access key and session token can read the record of messages that Anthropic flagged and sent to its organization for review. It supplies those credentials, a region, a workspace ID and the `rvc_...` case ID:

```bash
curl https://aws-external-anthropic.$AWS_REGION.api.aws/v1/compliance/review/cases/$CASE_ID \
    -H 'anthropic-version: 2026-10-21' \
    --aws-sigv4 "aws:amz:$AWS_REGION:aws-external-anthropic" \
    --user "$AWS_ACCESS_KEY_ID:$AWS_SECRET_ACCESS_KEY" \
    -H "x-amz-security-token: $AWS_SESSION_TOKEN" \
    -H "anthropic-workspace-id: $ANTHROPIC_AWS_WORKSPACE_ID"
```

This request is the Claude Platform on AWS form of the beta Get Review Case endpoint.